A podcast network runs a show-notes agent on Claude Managed Agents. Most of its work is routine, but the developer wants it to ask a stronger model how to structure long episodes, and he's been looking for a tool definition to add.

Managed Agents sessions support an advisor (beta), a higher-intelligence model that gives strategic guidance to the model doing the work. Here it is configured as part of the agent, not as a tool. He sets `advisor` in the agent's `multiagent` block; for an agent on Claude Sonnet 5.5, the entry inside that block can be:

```json
"advisor": {"type": "enabled", "model": "claude-opus-5-5"}
```

With that in place, the session's primary thread can consult Claude Opus 5.5 mid-turn. The `advisor_20260301` entry in `tools` is the Messages API way of enabling an advisor. On Managed Agents, the advice arrives as thread events on the session's event stream.